**My deploy script retries `helm upgrade` immediately whenever it times out. Any downside for self-hosted Claude Managed Agents?**

Yes. Helm's timeout ends Helm's wait, but the database migration's Job carries on. A fresh attempt restarts any index build that hadn't finished.

Inspect the migration before retrying. With `$server` holding the name of the server Deployment, run:

```bash
kubectl -n cma-server logs job/$server-migrate
kubectl -n cma-server get job $server-migrate
```

The first command shows the migration log and the second shows the Job's status. When the log contains no sign of trouble, the explanation might be a large database that only needs longer. In that case, hold off until the Job finishes, and run `helm upgrade` again at that point.